**Several blocks, one turn**

Tool use can lead Claude to produce more than one content block, and interleaved thinking can lead it to produce more than one thinking block. All of these can belong to a single assistant conversation turn on the Claude API. A developer working with thinking block clearing, the beta context editing strategy `clear_thinking_20251015`, should therefore not assume a one-to-one match between blocks and assistant turns.